# How a Funder Reviews Nonprofit Finances with Grant Guardian

Grant Guardian is the Patrick J. McGovern Foundation's Claude-based tool for financial due diligence, meaning the examination of a nonprofit's finances before a grant is awarded. The workflow below follows the description in the Claude Enterprise case study on the foundation.

1. **Configure the evaluation parameters.** A funder sets them according to its grant-making philosophy. One that focuses on emerging organizations, for example, can adjust the settings so that a newer nonprofit with a shorter financial history isn't automatically flagged as high-risk.

2. **Upload the documents.** The nonprofit's financial materials can be in any format, and the applicant does not need to reformat them.

3. **Let Claude extract and organize the figures.** Claude pulls out key metrics and arranges them into a standardized profile that matches the funder's specific criteria and values.

4. **Read the report.** Sabra Williams, IT Manager at the United Way of Greater Philadelphia and Southern New Jersey, described the experience this way: "You simply upload a nonprofit's financial documents, and Grant Guardian automatically generates a financial report that's easily interpretable to all, even those without an extensive finance background."

5. **Follow up with the nonprofit.** The tool gives no yes-or-no verdict and no single composite score. It helps the grant maker find the areas that need clarification or a deeper conversation.

6. **Make the funding decision as people.** Nick Cain, the foundation's Vice President of Strategy & Innovation, said, "We do not position or expect the tool to be used as the deciding factor." Standardized analysis allows direct comparison across applications while human judgment stays at the center of the decision.